**We want a dashboard that counts refusals by type. Must I parse Claude's reply text to guess the reason?**

Skip the text parsing, since the Claude API reports this in structured form. When a response has `StopReason` equal to `"refusal"`, it includes `StopDetails`, which carries a `Category` and an `Explanation`. With the Anthropic C# SDK, you read them like this:

```csharp
if (response.StopReason == "refusal" && response.StopDetails is { } details)
{
    Console.WriteLine($"Category: {details.Category?.Raw()}");
    Console.WriteLine($"Explanation: {details.Explanation}");
}
```

The `is { } details` pattern confirms that `StopDetails` is present before it is used. For your dashboard, group the counts on `details.Category?.Raw()` and log `details.Explanation` beside each entry.